**Why an auto mode session ended up in `default` mode**

A Claude Agent SDK session that was using classifier review under the `auto` permission mode can be found running in `default` mode without the application having asked for that mode. On Claude Code v2.1.299 and later, this happens when the session's model is replaced with one that auto mode can't work with. Three calls can trigger the change by switching the model: `set_model()`, `setModel()` and `applyFlagSettings()`.